**Q: I'm new to estimating, and half our quote requests arrive as a phone photo of a print. If the Claude for Manufacturing plugin can't find written dimensions, does it work out the tolerances from the picture?**

No. The plugin's `customer-inquiry-intake` skill, which reads a customer's request for quote (RFQ) into an intake form, tells Claude to extract what is visible when the drawing is an image with no dimensions in text, then mark that line for human review. Its rule is "Never infer a tolerance from a drawing."

A feature with no callout that falls under a general tolerance note is handled differently. There the skill applies the note, records `reading_basis: general_note` and cites the note. It counts that as reading what the customer wrote, not as inferring.